A product manager's team has long run its application as a hosted service, and a customer now wants a version to install on its own machines. The packages have not changed, so she assumes last year's license check still holds.

The `oss-review` skill in the `ip-legal` plugin of Anthropic's claude-for-legal repository gives her reason to check again. It tells Claude to establish the deployment model, the way the software is delivered, before classifying any obligations. The four options are SaaS, distributed binary, internal only, and embedded. The order matters because the same dependency list triggers different open source license obligations depending on how the code is deployed.

Her hosted product falls under SaaS, where users access it over a network. Compiled code shipped to the customer is a distributed binary. She can run `/ip-legal:oss-review` again and give distributed binary as the deployment model.